**Optional fields on the code execution tool definitions**

The code execution tool definitions in the beta Claude Messages API (`code_execution_20250522`, `code_execution_20250825`, `code_execution_20260120` and `code_execution_20260521`) each accept four optional fields: `allowed_callers`, `cache_control`, the boolean `defer_loading` and the boolean `strict`. None of the four versions lists an `input_examples` field. That is a difference from the bash tool definitions, which do include `input_examples`.

```json
{
  "type": "code_execution_20260120",
  "name": "code_execution",
  "allowed_callers": ["direct"],
  "defer_loading": false,
  "strict": true
}
```